Switching an application from one Claude model to another can mean changing how file editing is declared in Claude API requests. The reason is that the schema stub for the built-in text editor tool, a small object holding a `type` and a `name`, is tied to the model in use. A developer who needs the right tool version string for a given model version can find all of them at https://platform.claude.com/docs/en/agents-and-tools/tool-use/text-editor-tool.